Walls of text and overly terse prose each get their own remedy when a trial forecast report is edited. For the first, a long paragraph is split into units of 2–4 sentences that carry a single point and begin by stating in plain language what they establish. For the second, fragments and stacked parentheticals are written out as complete sentences explaining the fact's meaning for the forecast, with bracketed citations left at the sentence's end. Both remedies are instructions to Claude in `copyedit_section.md`, the copy-editing prompt of Anthropic's Clinical Trial Forecast skill.